**We're about to enable Claude Code Review on our GitHub repos. I assume I have to commit a workflow YAML to each one first, right?**

No, skip that. Claude's Code Review performs its reviews on Anthropic infrastructure, so the repositories being reviewed don't need any workflow files. The setup happens on claude.ai instead: an Owner or Claude Ship admin of your Claude organization opens Organization settings > Claude Ship, turns on the switch under Review, connects a GitHub account, makes sure the Claude GitHub App can access the repositories, and chooses which ones to add. None of those steps involves committing a workflow file.